**The `anthropic-beta` header is usually optional, so can I drop it when fetching Google data controls for a profile?**

No. The Claude API's Get Google-Managed Data Controls endpoint, which reads a user profile's keys and buckets for Claude on Google Cloud's Agent Platform, is in beta. Requests to it must carry `google-managed-data-controls-2026-09-01` in the `anthropic-beta` header:

```
GET /v1/user_profiles/{user_profile_id}/providers/google/data_controls
anthropic-beta: google-managed-data-controls-2026-09-01
```

The header takes an array of beta names, and this value has to be among them. Two further headers are accepted and are optional strings: `anthropic-version` and `anthropic-workspace-id`.